**Coming from an older release means more changes to apply**

The further behind a self-hosted Claude Managed Agents deployment is, the more release-specific adjustments its upgrade involves, because they accumulate from the newest group back to the installed release. By default they are made ahead of the maintenance window. They also stay out of the old release's files, as an unsupported setting would keep that release from starting. Individual items can state exceptions to both rules. These groups of adjustments are the "From" changes.